**Q: A colleague told me Sentry's `stats_v2` endpoint needs both a grouping and a field on every call. Is that so?**

Your colleague is right. In the sentry-api skill's reference in Anthropic's claude-tag-plugins repository, `GET /api/0/organizations/{org}/stats_v2/` marks two parameters as required. `groupBy` is repeatable and takes `project`, `outcome`, `reason` or `category`. `field` takes `sum(quantity)` or `sum(times_seen)`.

The endpoint also accepts `interval` (`1h` or `1d`), `category` (`error`, `transaction`, `attachment`, `replay`, `profile` or `monitor`), `project`, `outcome`, and `statsPeriod` or `start`/`end`.

```
GET /api/0/organizations/acme/stats_v2/?groupBy=outcome&field=sum(quantity)&category=error&interval=1d&statsPeriod=14d
```

A separate endpoint, `GET /api/0/projects/{org}/{project}/stats/`, is the legacy source of project event counts.